**Q: I'm fairly new to Claude Code and I suspect I'm using it clumsily. Is there anything that looks at my habits and tells me what to improve? I don't mean token totals.**

Run `/insights`. The command reports on how you work rather than on how many tokens you've used. It analyzes your recent Claude Code sessions and writes an HTML report that covers what you work on, the friction points in those sessions, such as misunderstood requests or buggy code, and suggestions for using Claude Code more effectively.

The analysis draws only on sessions from the machine where you run it. Sessions from your other devices and from claude.ai aren't included, so work done elsewhere won't be reflected in the report.